Managing one persona across a large number of sessions is easier when its definition lives in one place and carries a version number. Claude Managed Agents, currently in beta, is built around that idea. Model choice, system prompt, tools, MCP servers and skills are written down once, and every new session points to them by ID. The reusable, versioned configuration that holds these settings is called an agent.